**Decision guide: full plan now, or outline first?**

The `planning-goals` skill of the shopping agent in anthropics/commerce-agents gives Claude a rule for its first reply to a multi-item request. The reply normally uses `present_plan`, the tool that displays a plan as steps, each with a short label, one line of detail and its items, with Claude's pick first where there is a choice.

**Does the request name the goal, with clear steps?** Frame and fill in the same turn. Run the searches and propose one step per day, person or slot with items attached. Gaps and substitutions in the catalog do the work a question would have done.

**Is a framing fact missing?** Five facts shape a plan: goal, people involved, place, deadline and budget. Any that neither the request nor the profile supplies is replaced with a stated round-number assumption, for example "no budget given, so mid-range picks". The customer can fix it in a word.

**Is the doubt inside a step?** How many of one item to buy, or whether the step is wanted at all, is written on that step as an assumption. Items are not held back for it.

**Are the steps themselves in doubt?** This is the only case for sending steps first, and it arises when the customer asks where to start or the goal cuts along more than one line. `present_plan` then carries the labels and the budget split and no items, the one turn on which it goes out without products. The text asks the single question that would most change the outline, and items follow next turn. That question is never sent without the plan.

**Has the deployment registered a presentation tool built for this plan's shape?** Use it in place of `present_plan`, under the same rules.